Fixing the failed credential swap will have to wait until a teammate is back tomorrow, so the developer of a furniture maker's quoting assistant needs a sound way to leave the host overnight.

The host runs an MCP tunnel for Claude Enterprise on Docker Compose. The second tunnel client, started to take over with a new connect token, failed and has been removed. The old tunnel client still serves, but if it restarts it reads `data/connect-token`, which now holds the new token. When the cause can't be corrected immediately, the old token goes back into that file. He takes it from his secrets manager, where it stays until it's revoked, and reruns the storing command from the deployment directory, in the same shell:

```bash
(
  sudo -v && printf 'Connect token: ' && read -rs TOKEN; echo
  [ -n "$TOKEN" ] && printf %s "$TOKEN" |
    sudo install -m 0400 -o 65532 -g 65532 /dev/stdin data/connect-token &&
    sudo ls -l data/connect-token
)
```

The listing shows the current time and a size above zero.